**`tryAGI.Anthropic` as a package reference**

`tryAGI.Anthropic` is the NuGet package that a C# project should reference in order to continue with the former tryAGI community-built SDK. That client used to ship as `Anthropic` in versions 3.X and below. Since `Anthropic` at version 10 and later is the official Anthropic SDK for C#, a project that depends on the community client changes its package reference from `Anthropic` to `tryAGI.Anthropic`.